**I call several Claude models with preserved thinking and want predictable behavior when thinking goes stale. How?**

You have two routes to one consistent result from the prefix check, which tests that `system`, `tools`, and earlier messages haven't changed since each thinking block was produced.

The first is an append-only integration, so your code causes no failures. Return each assistant turn exactly as received, including thinking blocks with empty text. Build `system` and `tools` once per conversation. Add every update as a new message at the end and leave it there.

The second is setting `thinking.block_binding.prefix_mismatch_behavior`, available with the beta header `thinking-binding-controls-2026-08-01`. Send `"error"` on every request, and each failure becomes a 400 error your code can catch, whether you call Claude Opus 5.6 or Claude Opus 5.5.